**Every chat, I retype "always use one-line bullets." I already saved my preferences in Claude for Excel, so why doesn't Claude for PowerPoint pick them up?**

Instructions are kept separately per app. What you set in Excel or Word is separate from what you set in PowerPoint, and PowerPoint Instructions apply only to PowerPoint.

To stop retyping, open Settings in the Claude for PowerPoint add-in sidebar and fill in the Instructions field. Preferences there apply to every conversation in PowerPoint. The field suits brand guidelines like "always use one-line bullets" or "use the blue accent color for highlights", your preferred slide structure, and recurring context about your workflow.